A junior accountant tries to record a year-end value adjustment dated December 31 through Claude Code, and TRES Finance rejects it. The message mentions that something is locked, and she cannot tell whether she entered a bad value.

The tres-cost-basis skill in the TRES Finance plugin covers this failure among its guardrails. When a mutation, meaning a write to TRES Finance, fails with a "locked period" error, the timestamp falls within a locked accounting period. The error points to the date of her entry.

The skill tells Claude to inform the user of that cause and to say that she may need to unlock the period first. The guardrail applies to a mutation of any kind that fails with this error, not only to reevaluations like hers.